Upgrade day at a cinema chain usually means bumping a version and letting the deployment tool pull whatever it needs. The engineer who maintains the showtimes server's connection to Claude believes the tooling would refuse anything that the vendor hadn't signed.

That belief is wrong for an MCP tunnel in Claude Enterprise. Anthropic's release workflow signs the Helm chart and both images, `tunnel-gateway` and `tunnel-client`, but Helm, Argo CD and Docker don't check those signatures. The engineer has to check them herself with cosign 3 or later, before every install or upgrade.

The check has a boundary. It covers only the artifacts that Anthropic publishes. If the chain rebuilds an image to trust the certificate authority of a TLS-intercepting forward proxy, that rebuilt image has no signature from Anthropic. She therefore verifies the published release first and builds on the digests that passed.